Which Claude model suits an internal service that analyzes sales data, drafts content from the results, and reads charts supplied as images, all with clearly defined tasks? Data analysis, content creation, and visual understanding sit alongside bug fixes, targeted code generation, and agentic tool use among the typical uses of one model. That model is meant for well-scoped coding, agent, and enterprise workloads that need both speed and intelligence, and it is rated Fast on comparative latency within the current lineup. It is Claude Sonnet 5.6, model ID `claude-sonnet-5-6` on the Claude API.